Claude's side panel, which keeps an MCP App (an interactive interface inside a Claude conversation) open beside the chat on web and desktop, suits three kinds of content. The first is documents, boards, and maps that the user and Claude work on together. The second is results the user looks back at while asking follow-up questions. The third is editors and previews that change as the conversation continues. The panel isn't offered in every organization or conversation.